**Can I put any model in the `fallbacks` list, on any platform?**

*I figured server-side fallback in the Messages API was general purpose: pick any Claude model as backup, run it wherever. True?*

It was narrower than that when Anthropic's Claude Cookbook guide was published on June 9, 2026. Server-side fallback, where the API automatically retries a turn that safety classifiers blocked, had two limits at that date:

- **Platforms:** it was supported on the Claude API and Claude Platform on AWS.
- **Models:** it only supported falling back from Claude Fable 5 (`claude-fable-5`) to Opus 4.8 (`claude-opus-4-8`).

Anthropic said it expected to expand this. The feature used the beta header `server-side-fallback-2026-06-01`, and client-side fallback logic built on the Anthropic SDK helpers was the other option.